`cma-egress-gateway-key` is the generic Kubernetes secret that holds the gateway key for the egress gateway (`cma-egress`, the proxy between sandboxes and the internet) of self-hosted Claude Managed Agents. It exists in both the `cma` and `cma-server` namespaces with an identical value, stored under the key `gateway-key`. You generate that value once with `openssl rand -hex 32`:

```bash
GATEWAY_KEY=$(openssl rand -hex 32)
printf %s "$GATEWAY_KEY" | kubectl -n cma create secret generic cma-egress-gateway-key --from-file=gateway-key=/dev/stdin
printf %s "$GATEWAY_KEY" | kubectl -n cma-server create secret generic cma-egress-gateway-key --from-file=gateway-key=/dev/stdin
unset GATEWAY_KEY
```